**Q: This will be the first managed settings we've ever deployed to these laptops. It's just deny rules for Claude Desktop's own tools. Anything else I should include?**

Yes, one more key. Claude Desktop passes policies of its own to Claude Code, and on a machine without existing managed settings you need `parentSettingsBehavior` set to `"merge"` so that Claude Code goes on applying them. Put it beside the deny rules, shortened here to two servers:

```json
{
  "parentSettingsBehavior": "merge",
  "permissions": {
    "deny": ["mcp__ccd_*", "mcp__Claude_Browser"]
  }
}
```

The deny rules stop Claude from using those Desktop tools in Code tab sessions, while the `"merge"` value keeps the policies that Desktop hands down in effect.